**Q: Can you give me concrete cases of copy that suggests more than it says, and how claude-for-legal would repair them?**

The marketing-claims-review skill in the product-legal plugin of Anthropic's claude-for-legal repository lists three examples of implied claims, which are claims a reasonable reader infers although the copy never states them.

"Finally, a secure alternative" implies that competitors are insecure. The suggested fix is "Finally, security you can verify".

Customer logos shown without context imply that those companies endorse you. Labeling them "Customers include..." is fine, while "Trusted by..." implies more.

"Built for healthcare" implies that the product is HIPAA compliant, so the skill says to clarify or qualify the phrase.